**Comparing `data_refreshed_at` across a report and its total**

`data_refreshed_at` lets you tell whether two Usage and Cost Analytics API responses were built from the same data refresh. Every response carries one next to `data` (`Data` in C# and Go). Java and PHP call the field `dataRefreshedAt`, while C# and Go call it `DataRefreshedAt`. For a beta report by project or project tag (header `analytics-usage-cost-2026-08-24`), read the timestamp on the grouped report and on the total. Different values mean that a refresh happened between the requests, so send both of them again.